`chat-on-message` is the Zoom Video SDK for Web event that delivers incoming chat messages. Its listener is registered on the main `client` with `client.on`. The payload has six fields: `id` (message ID), `message` (the text), `sender` (`{ userId, name, avatar }`), `receiver` (`{ userId, name }` or `'everyone'`), `timestamp` (a Unix timestamp) and `isPrivate` (a boolean marking private messages).

```javascript
client.on('chat-on-message', (payload) => {
  const { id, message, sender, receiver, timestamp, isPrivate } = payload;
  console.log(`[${sender.name}]: ${message}`);
});
```